**Q: Our enterprise MSAs have 12-month notice windows. I think Renewal Watcher's default lookahead stops at 180 days and needs changing in two places. True?**

True. In the Renewal Watcher template from anthropics/claude-for-legal, the `deadline-calculator` worker's default lookahead tiers are overdue / 30 / 60 / 90 / 180 days. The README says to tune them when a team's renewal cycle is longer, and its example matches yours: multi-year enterprise MSAs (master services agreements) with 12-month notice windows. It gives the same advice for shorter cycles, such as SaaS order forms under one year. The two places to adjust are the tier thresholds in the deadline-calculator prompt and the corresponding sections in `alert-writer.yaml`.